# Decision guide: choosing an FXMacroData slash command

The FXMacroData plugin for Claude has six slash commands: `/connection-check`, `/currency-context`, `/macro-brief`, `/macro-research`, `/pair-brief` and `/release-context`. This guide matches the five research commands to the kind of result wanted, following the descriptions in the plugin's marketplace listing.

**You want a view of two currencies against each other.** Choose `/pair-brief`. It gives a macro view of an FX (foreign exchange) pair and covers the rate differential, the inflation gap, spot and upcoming event risk.

**You want currency history with its surroundings.** Choose `/currency-context`, which researches currency history alongside policy, curves, positioning and commodity context.

**You want to know what is scheduled, or what has recently changed.** Choose `/release-context`. It reviews scheduled macro releases together with recent publication or revision changes.

**You want a written summary with sources.** Choose `/macro-brief`. The result is a sourced macro brief, built from available releases and indicator history.

**You have a macro question of your own.** Choose `/macro-research`, which routes a macro research question through available FXMacroData tools with provenance, meaning a record of where the information came from.

Two commands end in "brief" and differ in scope: `/pair-brief` is about an FX pair, while `/macro-brief` draws on releases and indicator history. The two that end in "context" differ in subject, with `/currency-context` centred on currency history and `/release-context` centred on macro releases.